**Composite score in Brand Voice's discover-brand skill**

The discover-brand skill in Tribe AI's Brand Voice plugin for Claude Cowork scores each discovered brand source in two steps. First it combines five factor scores as a weighted sum:

```
final_score = (recency × 0.30) + (explicitness × 0.25) + (authority × 0.20)
            + (specificity × 0.15) + (consistency × 0.10)
```

It then multiplies that result by the trust weight of the category the material belongs to, such as AUTHORITATIVE or CONVERSATIONAL:

```
ranked_score = final_score × category_trust_weight
```

Recency has the largest weight in the sum and consistency the smallest.